A release engineer, Sofia, is reviewing a pull request that updates her company's Zoom diagnostics page. The change points to a newer JavaScript file but leaves the address of the accompanying WebAssembly file as it was. The author asks whether the two can be updated separately.

The partner-built Zoom plugin in Anthropic's knowledge-work-plugins repository advises against it. Its safe upgrade checklist for the Zoom Probe SDK says: "Pin JS/WASM assets to the same Probe SDK release and prevent mixed-version loading." JS refers to the JavaScript assets and WASM to the WebAssembly assets, and mixed-version loading is the case where the two come from different releases. The plugin's reference also lists runtime JS/WASM URL override mismatches as a compatibility risk. Sofia asks the author to point both assets at one Probe SDK release before she approves the change.